**Capping how much Claude generates**

To put an upper bound on generation in a Claude Messages API request, you give a number of tokens after which the model stops. A response can come in shorter than that number, since models may stop earlier. Values start at a minimum of 0, and the highest permitted value depends on which model is requested. The body parameter holding this number on `POST /v1/messages` is `max_tokens`.